**Runbook: retiring an old Managed Agents environment with the Claude PHP SDK**

Use these steps when a team has moved to a new environment and the previous one should go away. In Claude Managed Agents (under `$client->beta` in PHP), an environment is the configuration that a session points to through `environmentID` at creation.

**Step 1. Confirm the target.** Fetch the full list, then pull up the one candidate by its ID (environment IDs start with `env_`). Here `$oldId` holds that ID.

```php
$environments = $client->beta->environments->list();
$old = $client->beta->environments->retrieve($oldId);
```

**Step 2. Archive it.** After this call the environment is read-only. Sessions that already exist continue, so nobody's running work has to end first.

```php
$client->beta->environments->archive($old->id);
```

If a frozen environment is all the team wants, the runbook ends at this step.

**Step 3. Clear the sessions.** Full removal has a precondition: deletion is possible only when no session references the environment. Once the work in each session is no longer needed, delete the sessions one by one, using the IDs that the application stored in `$sessionIds`.

```php
foreach ($sessionIds as $sessionId) {
    $client->beta->sessions->delete($sessionId);
}
```

**Step 4. Delete the environment.**

```php
$client->beta->environments->delete($old->id);
```

Do not run step 4 while any session still refers to the environment; go back to step 3 and look for the one that was missed. Archiving is an optional stage in this sequence, chosen here because it locks the environment against changes while the remaining sessions finish.